Whenever a new supplier arrives, two people at a furniture importer get busy. Farid, the in-house counsel, reads the NDA stored in Box and sends it through DocuSign. Chloe, the operations manager, reviews the vendor and tracks the change in Asana. Both want Claude Cowork to help without assembling a setup piece by piece.

Anthropic's ready-made plugins, which bundle connectors with skills, cover both roles. The Legal plugin pairs Box, Egnyte, DocuSign, Slack and Atlassian with skills for contract review, NDA triage, signature requests and vendor checks, so it fits Farid. The Operations plugin pairs Jira, Asana and Notion with skills for vendor reviews, process documentation, change requests and capacity planning, so it fits Chloe. Vendor work appears in each: vendor checks in Legal and vendor reviews in Operations.